Every top-level keyword of a raw JSON schema becomes one dictionary entry when C# code requests structured outputs (schema-following responses) from Claude. The keys are `type`, `properties`, `required` and `additionalProperties`, and each value is converted to a `JsonElement` with `JsonSerializer.SerializeToElement(...)`. In the Claude C# SDK, that dictionary is assigned to `JsonOutputFormat.Schema`, which sits in `OutputConfig.Format` on `MessageCreateParams`.

```csharp
var schema = new Dictionary<string, JsonElement>
{
    ["type"] = JsonSerializer.SerializeToElement("object"),
    ["properties"] = JsonSerializer.SerializeToElement(new { urgent = new { type = "boolean" } }),
    ["required"] = JsonSerializer.SerializeToElement(new[] { "urgent" }),
    ["additionalProperties"] = JsonSerializer.SerializeToElement(false),
};

var client = new AnthropicClient();
var response = await client.Messages.Create(new MessageCreateParams
{
    Model = Model.ClaudeOpus5_6,
    MaxTokens = 1024,
    Messages = [new UserMessageParam { Content = "Is this ticket urgent? The server is down." }],
    OutputConfig = new OutputConfig { Format = new JsonOutputFormat { Schema = schema } },
});
```